Turning AI discovery into revenue is the stated purpose of a Claude-powered product for marketers. It pursues that goal, by its vendor's account, with a combination of AEO strategy, multichannel execution, and agents for marketers. The product making this claim in its Claude Marketplace listing is the AirOps AI Marketing Platform, which the listing labels an "AI Search Platform."